**Walkthrough: choosing a Google Cloud home for a traced agent prototype**

Mateo built a research agent with Managed Agents on the Claude API. He debugs it with OpenTelemetry, the vendor-neutral standard in which a trace records one request and each span records one step. To review a whole session across traces, he groups spans by `anthropic.session.id`. His company runs on Google Cloud, and he wants the agent moved there without giving up listed support for session tracing.

**Step 1: name the APIs in use.** The agent uses Managed Agents. A small summarizer beside it calls the Messages API. Both need traces.

**Step 2: sort the platforms.** OpenTelemetry support splits them in two. The Claude API, Claude Platform on AWS, and Claude Models on Google Cloud (Anthropic managed) list both APIs. Amazon Bedrock, Amazon Bedrock (bedrock-runtime), Claude Models on Google Cloud (Google managed), and Microsoft Foundry list just the Messages API.

**Step 3: compare the two Google Cloud options.** The Google managed offering would cover the summarizer but has no OpenTelemetry entry for Managed Agents. The Anthropic managed offering has entries for both.

**Step 4: check parity with the starting point.** Claude Models on Google Cloud (Anthropic managed) has the same OpenTelemetry API support as the Claude API: Messages API available, Managed Agents available, all models in each case. Claude Platform on AWS offers that same parity, which would matter if the company ran on AWS instead.

**Result.** Mateo selects Claude Models on Google Cloud (Anthropic managed).